Hannah is debugging a recipe-planning app whose Model Context Protocol (MCP) client never shows any of the server's diagnostic output. She has confirmed that the server has plenty to report, and she has resorted to reading its console in a second window.

Under MCP protocol version 2026-07-28, log messages are something the client opts in to. They travel from server to client as `notifications/message` notifications, and the client signals that it wants them by setting the key `"io.modelcontextprotocol/logLevel"` inside a request's `_meta`. Hannah's requests never set that key, so her client has not opted in. Adding `"io.modelcontextprotocol/logLevel"` to the `_meta` of her request, spelled exactly that way, is the step she missed.

One caution applies before she builds much on it: the `notifications/message` logging notification is deprecated as of version 2026-07-28, while remaining in the specification for at least twelve months.